**Q: I only have the ID that Slack itself uses for our workspace. I was hoping to check whether it's been set up for Claude Tag, and I assume that if it hasn't, I'll always just get an empty result back. Is that right?**

Not always. Pass `slack_workspace_id` to the Claude API's beta List Slack Workspaces endpoint, `GET /v1/organizations/claude_tag/slack_workspaces`, to look up one workspace by its Slack identifier. When the workspace is set up, `data` holds it, and when it is not set up, `data` is empty. The exception is a workspace of a Slack Enterprise Grid that your organization has connected: it returns 404 until it is set up. Your check should handle both outcomes.